The tl;dv connector brings meetings recorded by tl;dv, an AI notetaker for Google Meet, Zoom and Microsoft Teams, into Claude. According to its Claude marketplace listing, users can ask Claude for four kinds of help: pulling meeting minutes, extracting action items and decisions, drafting follow-ups, and searching their meeting history. The listing names three ways to run that search, which are by topic, by client and by speaker.